**I've inherited a Go service that answers tool calls for Claude Managed Agents sessions it never creates. Do I need a side channel to learn which ones run tools asynchronously?**

No side channel is needed, because the session response carries the setting. In Go and C# the field is `AsyncTools`, in Java and PHP it is `asyncTools`, and in Python it is `async_tools`. A Claude Managed Agents (beta) session created with async tools on holds this value:

```json
{"type": "enabled"}
```

Check it to select how your service answers calls. With async tools enabled, act on each call's own event, such as `agent.custom_tool_use`, instead of waiting for `session.status_idle`. The setting can't change after creation. Your code should also tolerate a `Type` or a field there that it doesn't recognize.